A heating contractor finds a government job posting on Friday night and feels the urge to open a blank document and start on the technical approach right away. He has perhaps three free evenings this month.

The grant-rfp-writer skill in Anthropic's small-business plugin says to stop and make the go/no-go decision first, meaning the call on whether to bid at all. Its gotchas file describes drafting before that decision as "the most expensive failure in the whole skill." The reasoning is that an evening, often several, gets spent on a response the organization was never eligible for, by a person who has very few evenings, and the rejection arrives without the proposal ever being scored.

In the file's good example, the eligibility check takes ninety seconds, ends in a decision not to bid, and leaves the evening free for a bid that can be won.